# How to run a first test of an OAuth-protected MCP server

These steps apply to a Model Context Protocol (MCP) server that uses OAuth 2.1 over HTTP and listens at `http://localhost:3000/mcp`.

**1. Check discovery.** Neither request needs a token:

```bash
curl -i -X POST http://localhost:3000/mcp
curl http://localhost:3000/.well-known/oauth-protected-resource/mcp
```

The first should print a `401` status with a `WWW-Authenticate` header. The second should print the Protected Resource Metadata (PRM) document, in which you should find your server's URL and your issuer.

**2. Read the authorization server's metadata.** Open its metadata URL (called `METADATA_URL` in the example servers of MCP's authorization guide) and look for `code_challenge_methods_supported`. Some clients connect without that field, while others refuse. When a client will not start the flow, confirm the field is there and that the metadata's `issuer` matches the PRM document.

**3. Run the whole flow with the MCP Inspector.** It requires Node.js 22.23.4+, 24.22.1+, or 26.12.1+. This command logs in and then calls a tool named `add`:

```bash
npx @modelcontextprotocol/inspector --cli http://localhost:3000/mcp --transport http \
  --protocol-era modern \
  --client-metadata-url https://app.example.com/oauth/client-metadata.json \
  --method tools/call --tool-name add --tool-arg a=2 b=3
```

With `--protocol-era modern`, the Inspector speaks the 2026-07-28 protocol. The `--client-metadata-url` value points to a client metadata document that you host.

**4. Optionally, connect from Visual Studio Code.** Open the Command Palette, run **MCP: Add Server**, pick HTTP, and type `http://localhost:3000/mcp`.